Iterating, which means refining through follow-up turns, is the signature move in Claude's Chat according to Anthropic's AI Fluency Index. A signature move is the gateway behavior that most reliably lifts the other fluency indicators. Chat users who iterate show stronger fluency on every other dimension the Index measures. Users who send one message and leave show almost no critical evaluation at all. A Chat curriculum that does not establish iteration early will struggle to build anything on top of it.